`BetaManagedAgentsAgentToolsetDefaultConfig` is the resolved default configuration for agent tools in Anthropic's beta Managed Agents API. The object has two fields, neither of them marked optional. One is `enabled`, a boolean, and the other is `permission_policy`, the permission policy for tool execution, which is one of three policy types.

```
BetaManagedAgentsAgentToolsetDefaultConfig object
  enabled: boolean
  permission_policy: BetaManagedAgentsAlwaysAllowPolicy or BetaManagedAgentsAlwaysAskPolicy or BetaManagedAgentsAutoPolicy
```